Copying a Claude API model ID into an Agent Platform request calls for a check of the model's generation. For Claude 4.6 and later, use the ID as it stands. For anything earlier, swap the hyphen ahead of the snapshot date for `@`, so that `claude-haiku-4-5-20251001` is written `claude-haiku-4-5@20251001`. This `@` form is the convention of Claude Models on Google Cloud (Google managed), the offering Google operates.